**Stopping memory for a while without losing notes**

Someone who wants Claude to stop consulting and updating its notes, but who doesn't want those notes deleted, can do that alone in Claude Desktop on third-party (3P) where sessions run on the device. They go to **Settings > Your Claude** and switch off **Use memory in sessions**. Starting with Claude Desktop 7.37095.0, the app follows up by asking how memory should be turned off, and the option that keeps the files untouched is **Pause memory**.